Personal settings or project settings can be kept out of a Claude Agent SDK agent by naming only the sources that it should read. An agent that should follow a project's shared settings, without the user and local ones, is configured in Python like this:

```python
options = ClaudeAgentOptions(
    setting_sources=["project"],
)
```

Any of the three sources (user, project, local) left off the list is skipped. The option is `setting_sources` in Python and `settingSources` in TypeScript, where the value is written `["project" as const]`.